**If I set `max_items = 0` on `anthropic_beta_effective_spend_limits`, I get everything back, right?**

That's correct. In the Anthropic Terraform provider, `max_items` on this data source is a Number giving the maximum number of items to fetch, and when it is unset or 0, all items are fetched. A positive value caps the fetch:

```hcl
data "anthropic_beta_effective_spend_limits" "sample" {
  max_items = 10
}
```

It is one of three optional arguments. The other two are `period` and `user_ids`, both of type List of String, which narrow the report to particular limit periods and particular members. None of the three is required.